**My habit is verbose logging on any failed AWS command. Fine for the EFS deploy?**

Skip it here. Don't add `--debug` to any command while you troubleshoot the CloudFormation deploy for Enterprise Frontier Safeguards (EFS, beta) customer-owned storage, since debug output can contain your AWS session token.

You have two other ways to find the reason for a failure. In the **Connect storage** dialog, the **Create in AWS** step shows two read-only commands beneath the deploy command, and you can run those. Or open the stack in the AWS CloudFormation console and read its **Events** tab.

If neither makes the cause clear, send all of the output to your Anthropic account team.